**I figured a thinking block with no text is just noise, so my client library filters those out of Claude responses, along with an `input_transformations` array that I don't use. Was that a mistake?**

It was. Return both to the caller. A thinking block whose text is empty is still complete, because its `signature` holds the reasoning in encrypted form. On models with preserved thinking, such as Claude Sonnet 5.6, callers have to send the whole `content` array of each response back to the Claude API, in order, empty-text thinking blocks included. They can't send back what your library removed. The `input_transformations` array also belongs in what you return, whether or not your own code reads it. Proxies and gateways follow the same rule.